A graduate student named Tomás has a thesis deadline and a Claude payment that will not go through. The message says only that his card was declined, and he wants a checklist instead of guessing.

Several common factors can contribute to a card decline when paying Anthropic for Claude:

- The billing location is not on Anthropic's list of supported billing locations.
- The billing address differs from the one on file with the bank.
- 3D Secure (3DS) verification, an authentication step that some transactions require, was not completed.
- The payment method is unsupported, such as PayPal or Venmo.
- The payment method lacks enough funds for the total amount.
- A temporary technical issue or network disruption interfered.

Tomás can check each item in turn. Because Anthropic does not get detailed decline reasons from issuing banks, he should ask his own bank which cause applied if the checklist does not settle it.